**Four channels, four services on Android**

Chat, video, ZVA and scheduled callback are the four channels that a native Android app can integrate through the Zoom Contact Center SDK for Android, and every one of them has its own service. The partner-built Zoom plugin's `contact-center/android` skill, in Anthropic's anthropics/knowledge-work-plugins repository, names the calls that expose those services, in the same order:

```
getZoomCCChatService()
getZoomCCVideoService()
getZoomCCZVAService()
getZoomCCScheduledCallbackService()
```